**Q: Fable 5.2 vs. Mythos 5.2. Difference?**

Access. In capabilities, Claude Fable 5.2 and Claude Mythos 5.2 are the same.

Claude Fable 5.2 (`claude-fable-5-2`) is the most capable Anthropic model that every customer can use, and it's built for demanding reasoning and long-horizon agentic work. Claude Mythos 5.2 (`claude-mythos-5-2`) is restricted to organizations that have been verified through one of Anthropic's verification programs. The [Cyber Verification Program](https://support.claude.com/en/articles/14604842) is one example of such a program.

An unverified organization therefore can't use Claude Mythos 5.2, but Claude Fable 5.2 gives it matching capabilities without the verification requirement.